Last semester one of Gareth's family clinic students emailed a client a letter he had never seen. He wants to spell out the moments when a student has to pause and come to him. The build-guide skill, part of the legal-clinic plugin in Anthropic's claude-for-legal repository, raises this in the checklist it gives supervising attorneys who are writing a practice-area guide: "When must the student stop and get your sign-off?"

The checklist names four examples: filing, sending something to a client, making a representation and advising on strategy. The emailed letter falls under the second. Gareth runs `/legal-clinic:build-guide` and gives his answer during the interview. The guide configures review gates, which according to the skill route the items a supervisor cares about to that supervisor.